**`"pending"` MCP status in the Claude Agent SDK init message**

`"pending"` is one of the status values an MCP (Model Context Protocol) server can have in the `system` message with subtype `init` at the start of an Agent SDK query. By itself it doesn't signal a failure. It covers three cases: the server hasn't connected yet, its tool list was served from the cache, or the connection deadline expired. In the last case the server reports either `"pending"` or `"failed"`, depending on timing. Check again later with `mcpServerStatus()` in TypeScript or `ClaudeSDKClient.get_mcp_status()` in Python.